The question to ask before stopping a recurring agent job is whether it will ever need to run or be edited again. If it might, the scheduled deployment in Claude Managed Agents (beta) should be paused, because an unpause brings it back. If the job is retired for good, archiving fits: it ends the cron schedule permanently and locks the deployment against changes. With the Python SDK, the temporary choice is `client.beta.deployments.pause(deployment.id)` and the permanent one is `client.beta.deployments.archive(deployment.id)`.